Jaime Tatis, Chief AI Officer at the Canadian communications technology company TELUS, commented on the company's relationship with Anthropic in an Anthropic customer story. "Our partnership with Anthropic has been invaluable," Tatis said. Tatis added that Anthropic's commitment to building reliable, ethical AI aligned with TELUS's own vision, which is to democratize access to AI while maintaining trust and safety.